An open-source drone firmware project keeps its setup guide in `setup.md`, and a maintainer building a help bot wonders whether Markdown needs converting before Claude can use it.

No conversion is required, because a .md file is already plain text. The bot can read it and include the contents directly in a message, or upload it once through the Claude Files API and reuse the ID. When uploading, set the content type explicitly to `text/plain`, as in this Python SDK call:

```python
uploaded = client.files.upload(
    file=("setup.md", open("/path/to/setup.md", "rb"), "text/plain"),
)
file_id = uploaded.id
```

`text/plain` is the MIME type that corresponds to the `document` content block for plain text, so the uploaded guide is then referenced in a Messages request through a `document` block carrying that `file_id`.